# Troubleshooting: a plugin's hooks don't run in a Claude Desktop SSH remote session

**Symptom.** A plugin's hooks don't run on the SSH host where a remote session's Claude Code engine runs. Hook copying needs Claude Desktop 7.37095.0 or later, with macOS or Linux on both device and host.

**First, see whether the plugin arrived.** Claude Desktop doesn't copy a plugin at all in cases such as these:

- Its manifest declares hooks, and either its hooks stay on the device or the device runs a version before Claude Desktop 20.3155.0.
- Only the device's Claude Code managed settings install it and turn it on.
- The session starts through a launcher on the host that locates Claude Code itself and that the host's managed settings don't name. When those settings name the launcher, hooks are copied.

**If the plugin arrived without hooks, check the deployment:**

- The device gets its configuration from the Enterprise Admin Console.
- The inference provider is the Claude API, or Code sessions get `code` (not `cli`) settings from a Claude apps gateway.
- The device's managed settings keep the hooks from running on the device, for example through `allowManagedHooksOnly` or a `strictKnownMarketplaces` list that doesn't allow the plugin's marketplace.

**Then check the plugin:**

- It has a mod, so the entire `hooks` directory is left out and the mod doesn't run either.
- It declares `userConfig` options or dependencies.
- Its marketplace was added by the user from a folder or file on the device.

**Messages.** Look for `A plugin from your organization runs without its hooks on <host>` plus a reason, or `A plugin from your organization has hooks that can’t be sent over SSH, so it runs without them on <host>.` Some appear only the first time on a host, and silence doesn't prove that hooks ran.